**Cleaning request logs before comparing them**

A developer hunting a prompt-cache miss on the Claude API diffs two logged requests, and the first highlighted line is a block that carried a breakpoint last turn and lacks one now. This lead is false. The breakpoint advances to the latest turn on each call, so it always shows up as a difference, yet the previously marked block continues to hit the cache. The fix is a preprocessing step that drops every `cache_control` field from both payloads, after which the diff exposes only content changes that can break the prefix.